Priya maintains an internal dashboard, and a teammate has handed her the ID of one environment her team set up through the Claude API. She wants its name, description and configuration on screen.

The Get Environment endpoint fits, because it retrieves one specific environment by its ID. It is a `GET` request to `/v1/environments/{environment_id}`, and it sits in the beta part of the Claude API reference. Priya puts the ID in `ENVIRONMENT_ID` and runs:

```bash
curl https://api.anthropic.com/v1/environments/$ENVIRONMENT_ID \
    -H 'anthropic-version: 2026-10-21' \
    -H 'anthropic-beta: managed-agents-2026-04-01' \
    -H "Authorization: Bearer $ANTHROPIC_API_KEY"
```

A successful call answers with a `BetaEnvironment` object describing that single environment.